**Q: Do dynamic workflows qualify for ZDR, yes or no?**

No, with one exception. Dynamic workflows in Claude Managed Agents are not eligible for zero data retention (ZDR). The exception is self-hosted Managed Agents under Legacy ZDR, and both parts of that condition matter: the Managed Agents setup has to be self-hosted, and it has to be under Legacy ZDR.

Dynamic workflows is the beta feature that lets an agent write programs that run many agents and start them as workflow runs. Those runs happen inside a session, which is a stateful resource whose transcript persists until you delete it.